**Am I right that the review-reputation example keeps Google and Yelp scores apart instead of blending them into one number?**

Yes. In the example report for the review-reputation skill, from Anthropic's small-business plugin in the knowledge-work-plugins repository, each platform's rating stands alone. The sample business, Okonkwo Mechanical, has a Google rating of 4.3 from 34 reviews, down from 4.6 in the prior 90 days, while Yelp shows 4.0 across 11 visible reviews. The report gives its reason in one line: "These are separate populations and are not averaged together." The people who reviewed on Google and the people who reviewed on Yelp are treated as different groups, so no combined score appears in the report.